**Some of our images are on disk, some are at public URLs, and one document was already uploaded. Which of those can the Rust SDK pass to Claude?**

All of them. The Anthropic Rust SDK (beta) builds images and documents from four kinds of input: bytes, a URL, base64 data, or an uploaded file.

```rust
let chart = tokio::fs::read("chart.png").await?;
let on_disk = ImageBlockParam::from_bytes(chart, Base64ImageSourceMediaType::Png);
let remote = ImageBlockParam::from_url("https://example.com/photo.jpg");
let encoded = ImageBlockParam::from_base64("iVBORw0KGgo=", Base64ImageSourceMediaType::Png);
let uploaded = DocumentBlockParam::from_file_id("file_abc123");
```

For the file on disk, read its bytes and call `from_bytes`. Both `from_bytes` and `from_base64` also take a media type, `Base64ImageSourceMediaType::Png` in this example. `from_url` takes the address, and `from_file_id` takes the ID of the file you uploaded earlier.